**Stopping git bash from reading `/p` as a path**

Git bash interprets a single `/p` as a path, so a property switch for a Zoom Windows SDK build has to be doubled to `//p:`. The executable itself is referred to with forward slashes, for example `/c/Program Files (x86)/Microsoft Visual Studio/2022/BuildTools/MSBuild/Current/Bin/MSBuild.exe`. These two rules make up the MSBuild command pattern that the Zoom plugin's Windows build-errors guide, in Anthropic's knowledge-work-plugins repository, gives for building from git bash.

```bash
"/c/Program Files (x86)/Microsoft Visual Studio/2022/BuildTools/MSBuild/Current/Bin/MSBuild.exe" \
  "C:\tempsdk\zoom-windows-sdk-sample\ZoomSDKSample.vcxproj" \
  //p:Configuration=Release //p:Platform=x64
```